**How do I see whether the reference genome is already on my machine before I start an nf-core run?**

If you are using the nextflow-development skill from the bio-research plugin in Anthropic's knowledge-work-plugins repository, this is the first part of Step 5, Configure & Run. The skill has a script, `manage_genomes.py`, with a `check` command that reports whether a genome is available. When the genome is not installed, the `download` command fetches it. Replace `<genome>` with the name of the reference you want, such as GRCh38 for human data.

```bash
python scripts/manage_genomes.py check <genome>
# If not installed:
python scripts/manage_genomes.py download <genome>
```